**The Drafts MCP server for macOS**

Drafts, an entry in the plugins section of the Claude marketplace, is a server built on the Model Context Protocol (MCP). Its job is to let AI assistants interact with the Drafts app on macOS, and it reaches the app through AppleScript. The plugin and the app share a name, so it helps to keep them apart: the app holds the drafts, and the MCP server gives an assistant a way to work with them. The marketplace listing carries an "Add to Claude" link.

According to the listing, an assistant using the server can manage drafts, workspaces and tags, and can run actions, all programmatically. These abilities are offered as named tools, and every tool name begins with the prefix `drafts_`.

*Workspaces.* Three tools concern the app's workspaces: `drafts_list_workspaces`, `drafts_get_current_workspace` and `drafts_get_workspace_drafts`.

*Tags.* Another three concern tags: `drafts_list_tags`, `drafts_get_tag` and `drafts_add_tags`.

*Actions.* Two tools cover Drafts app actions. One is `drafts_list_actions`, and the other is `drafts_run_action`.

A naming pattern runs across these groups. Workspaces, tags and actions each have a tool with `list` in its name, followed by the plural noun. The remaining tools in each group use a different verb: `get` appears for workspaces and tags, `add` appears for tags, and `run` appears for actions. These eight tools are part of a set of nineteen, and the other eleven deal with the drafts themselves.